**Q: We're new to this. If the whole team is prototyping with Claude Code, what stops the product from turning into a patchwork?**

"The Claude Code guide for startups," dated August 20, 2026, points to skills, which it describes as reusable instruction files that encode a team's standards and context. The guide acknowledges that the line between "everyone ships" and "piecemeal" can be thin, since feature prototypes from any contributor still have to be integrated into a product that feels like a cohesive whole. It says skills can help keep development aligned even as the process becomes more democratized. The guide also says skills can get new developers and non-technical employees onboarded and up and running quickly.